An email marketer at a garden supply retailer wants to know, while working in Claude, whether last month's newsletters reached inboxes and what rival shops have been sending. She also hopes to have next week's campaign checked before it goes out.

The Validity Engage plugin, listed in the Claude marketplace, covers the first two wishes. It connects Claude to Validity Engage and retrieves three kinds of data: Inbox placement, Deliverability, and Competitor Intelligence & Inspiration. She can add it with the "Add to Claude" button on its listing.

Her third wish falls outside what it does. The plugin is read-only, so it fetches data without changing anything, and it does not currently support Pre-send QA, the quality checking of an email before sending. She would need to handle that check some other way for now.